Marta administers tooling for a consultancy where Claude Code use is bursty: quiet for hours, then a dozen people start work at once. She'd rather start machines when work arrives than keep a static pool running all day.

On-demand runners in Claude Code self-hosted environments (public beta on Team and Enterprise plans) fit this pattern. She runs the orchestrator subcommand:

```bash
claude self-hosted-runner orchestrator
```

The orchestrator polls Anthropic for sessions that are queued with no runner available. For each one, it invokes her `spawn-runner` hook, which boots one runner for that session. The alternative is a fixed fleet, a static set of runner replicas scaled on the Prometheus metrics each runner serves.